Sandbox time is not part of the per-chart costs Anthropic reports for Chartography, Surge AI's chart-reading benchmark, which ran on Claude Managed Agents in the standard cloud sandbox. The reported figures reflect what a customer running the agent routinely is billed, minus that item. In the August 2026 runs, sandbox time added less than 1% to the cost.